**Avoiding Opus-rate billing for Claude Code on Google Cloud**

Opus-rate charges are the result when a Claude Code deployment on Google Cloud's Agent Platform (formerly Vertex AI) leaves the primary model unpinned. Since each token costs more on Opus models than on Sonnet models, a team may prefer Sonnet 5 for its main work. Making that change means supplying Sonnet 5's full model ID in the `ANTHROPIC_MODEL` environment variable, shown here in PowerShell:

```powershell
$env:ANTHROPIC_MODEL = "claude-sonnet-5"
```